Sofia tried Claude Code once on her mobile app's codebase, asked for a change that spanned many files, and felt uneasy watching it begin. She wants a calmer second attempt.

Two starting habits are recommended. The first is to run `/init` early. With this command Claude reads the project, and doing it soon pays off because context compounds:

```
/init
```

The second is to begin in plan mode for anything touching multiple files. Plan mode is a permission mode in which Claude proposes and the user approves before anything changes. Sofia presses Shift+Tab until she sees "plan", then describes the change. She gets a full proposal to read before a single file moves, and approves it only when it matches what she intended.